An operations director at a construction firm wants finance to build dashboards and spreadsheets with Claude, the bid team to make decks and documents, and only the brand team to edit company colors and fonts.

Custom roles on Claude Enterprise plans have a separate capability for each of these. Design, Docs, Slides, Data, and Motion each grant starting artifacts from the template of that name. Sheets (beta) grants starting spreadsheets with formulas and formatting, and Whiteboards (beta) grants starting boards for sketching and arranging ideas with Claude. Design systems grants creating and editing design systems, while Claude Design [standalone] grants access to standalone Claude Design at claude.ai/design.

The director gives finance Data and Sheets (beta), the bid team Slides and Docs, and the brand team Design systems, alongside the Artifacts capability needed to create artifacts. Each feature must also be on at the organization level, or no role can grant it.